**`toolPolicy` in a `managedMcpServers` entry**

`toolPolicy` sets tool approval for an org-pushed MCP server in Claude Desktop on 3P (third-party). It is an object that maps tool names to values such as `allow`, `ask` and `blocked`:

```json
{
  "toolPolicy": {
    "read_*": "allow",
    "delete_*": "blocked"
  }
}
```

On third-party, "Always ask" and "Blocked" stop plugins' own calls, except calls to SSH hosts. A plugin's own code can call an `allow` tool or an unlisted tool without approval. Some built-in write tools ask by default.